**`model`** is a string-or-null field on each message returned by the Claude Compliance API's local session messages endpoint. On an assistant turn it names the model that served the turn, as reported in the `model` field of the underlying Messages API response. It is null on user messages. It is also null on any assistant message whose `provenance` is set: client-asserted history and synthetic markers were not produced by a model during the session, and the serving model of unavailable content is not known.